**Q: If my app uses both Apple's on-device models and Claude, how is that supposed to feel to the person using it?**

Anthropic's description of the pairing is: "It's one experience for the user, backed by the right model for each step." That line comes from its June 8, 2026 announcement of a Swift package that calls Claude through Apple's Foundation Models framework. Apple's on-device models can take fast, local tasks such as summarization or extraction, and Claude takes over when a request calls for multi-step reasoning, code generation and more. Claude's response can be streamed back into the same view, so both steps appear in one place.